The marketing-claims-review skill, which Anthropic includes in the product-legal plugin of its claude-for-legal repository, lists "Guaranteed" among absolute claims, the kind that a single counter-example makes false. Its guidance is that the word should appear in marketing copy only if the company actually offers a guarantee with terms. The reason it gives is that the word creates warranty exposure.